**Q: We're porting our Okta federation code out of Python. I assume the option is `identity_token_provider` in every Anthropic SDK, give or take casing?**

Not quite. Workload Identity Federation lets a workload exchange an Okta JWT for a short-lived Claude API access token, and each SDK names the option that receives the Okta token in its own way:

| SDK language | Option |
|---|---|
| Python | `identity_token_provider` |
| TypeScript | `identityTokenProvider` |
| PHP | `identityProvider` |
| C# | `IdentityTokenProvider` |
| Go | `option.WithFederationTokenProvider()` |
| Java | `IdentityTokenConfig` |
| Rust | `.identity_token()` |

TypeScript and C# do change only the casing of the Python name. PHP drops the word "token", while Go, Java and Rust use different names that a mechanical conversion would miss.